The **GitHub CLI** entry under **Settings > Applications > Authorized OAuth Apps** on GitHub owns the token that `/web-setup` sent to Anthropic, provided you signed in to `gh` through the browser. Revoking that entry invalidates the token itself. It also signs the GitHub CLI out on your machines, and Claude Code cloud sessions lose GitHub access until you run both commands again: `gh auth login` in the shell, then `/web-setup` in the Claude Code CLI.